**Plugin marketplace (Claude Code)**

A plugin marketplace is a catalog for Claude Code that lists plugins and records where to fetch each one. A plugin is an installable bundle of skills, hooks, subagents, and MCP servers. You add a marketplace a single time, and from then on you install its plugins by name. Marketplaces are how plugins get distributed across teams.